"Is cleaning up the prompt worth an afternoon?" asks the developer of two Claude API products: a museum audio-guide writer whose long prompt has gathered patches for years, and a gift-shop chatbot whose prompt has only a few stale lines. Both are moving to a current Claude model.

A prompt audit, meaning a review that finds dated content, pays off in proportion to how dated the prompt is. One measured Claude migration had two arms. In the harder arm, with a heavily dated and extended prompt, the model upgrade alone barely moved accuracy, while auditing the same prompt recovered more than ten times the gap. In the milder arm, with lightly planted cruft, the gap was about 2×.

The audio guide resembles the harder arm and the chatbot the milder one. Both should be audited before any model comparison, with the gain measured on each product's own eval.